A theoretical computer scientist wants a shorter proof search, saved to a folder of her choosing, with one helper thinking harder than usual. Anthropic's math-proof plugin for Claude Code takes options before the problem. `DIR=path` picks another run folder, and the multi-agent `siege` skill takes settings such as `MAX_ROUNDS=8`, with the full list in its SKILL.md:

```
/math-proof:siege DIR=path MAX_ROUNDS=8 problem.md
```

Changing a sub-agent's thinking effort is done through its definition file. She copies that file from the plugin's `agents/` folder into `~/.claude/agents/`, leaves its `name:` line unchanged, and edits the `effort:` line. Her copy takes precedence over the plugin's version, so the sub-agent runs with the effort she set.